Reversia, a Shopify translation platform, ran a structured benchmark when it decided to rebuild its translation layer on a large language model (LLM). The team tested models from multiple providers side by side, using real merchant content across multiple language pairs. Its four quality criteria were translation quality, contextual understanding, tone consistency, and the ability to handle glossary rules and HTML structure. Claude scored highest on all four, according to Anthropic's case study, which names Claude Sonnet 4.6 as the primary translation model Reversia was running at the time it was written.